**Should I strip empty thinking blocks before sending history back to Claude?**

*I clean up my message history before each Claude API call, and I've been thinking of dropping any thinking block with no text, since it looks like junk. Safe to do?*

Leave those blocks in. A thinking block with no text is valid as long as it carries a signature, and you should return it to the Claude API the same way you return any other block.

Blank text is common: on many models the `display` setting in `thinking` defaults to `"omitted"`, which produces exactly this kind of block. Editing, reordering, or dropping a thinking block from a run of blocks can cause a 400 `invalid_request_error`, so send each assistant turn back exactly as you received it.